**Q: I'm new to Anthropic's Compliance API, and we have several organizations under one parent organization. Am I right that the call for listing Code Artifacts covers the Artifacts those organizations own?**

Yes, that is its scope. The endpoint is named List Code Artifacts, and it lists Artifacts owned by organizations under the parent organization. You call it with a `GET` on the base path of the Compliance API's Code section:

```
GET /v1/compliance/apps/code/artifacts
```

The path contains no `artifact_id`, which sets it apart from the other three Code endpoints. Those each act on a single Artifact: two download its content and one deletes it.